Kenji's legal research agent runs on Opus through the Claude API. One step merely scans a long case index and reports a count, and paying Opus rates for that scan bothers him.

A subagent, a nested messages loop with its own context that returns a single line, lets him change models for that step. Each subagent is an independent call, so its `model` string can differ from the parent's and is often a cheaper one, such as a Haiku model.

The trade-off involves prompt caching, which reuses earlier tokens instead of reprocessing them. The subagent starts from a fresh prefix with no cache shared with the parent. Kenji should compare sizes: the pattern wins when the subtask's tool results are large relative to the parent's cached prompt. His long index next to a short parent prompt fits that condition.